**What triggers the Console's domain check on a live app**

The domain check on a live Linked billing app runs only after an edit to the homepage or a redirect URI. When it runs, the Claude Console looks at every domain the app uses, edited or not, and names those that none of the organization's proven domains cover. Local redirect URIs (`localhost`, `127.0.0.1`, `[::1]`) aren't checked, though changing one still sends the app to review. With invoiced billing, neither the check nor a review follows. Linked billing is in the Claude Platform OAuth beta.